# BannerWise at Banner Health: A Timeline

BannerWise is the enterprise AI platform of the nonprofit health system Banner Health, and it is powered by Claude Sonnet 4.5. These milestones come from Anthropic's case study of Banner.

**The first 30 days.** Banner's technology teams went from project approval to a functioning proof of concept in less than 30 days. They placed Claude inside Banner's own AWS infrastructure, on a stack built with Amazon Bedrock, so that patient data never left Banner's secure environment.

**From June 2025.** The oncology pilot had processed over 1,400 clinical notes since June 2025, as counted in the case study.

**By the end of 2025.** Banner put BannerWise in the hands of every employee. The platform is available to 55,000+ people across Banner's hospitals and medical offices in six states, and it handles communications, content creation, knowledge retrieval and complex document analysis.

**At the time of the case study.** Three efforts were in progress. Banner was expanding chart preparation to specialties including neurology, cardiology and infectious disease. The team was developing an automation agent with Anthropic technology to streamline the workflow. The organization was also exploring Claude Code for its software development practices.

**Planned for later.** Future applications were to extend across customer experience centers, revenue cycle operations and supply chain management.

**By the end of 2029.** This is the deadline for the goal that Banner set against the backdrop of a national provider shortage: cutting clinicians' administrative tasks by 50% while improving the experience of patients and providers. The 50% figure is a target, not a reported result.